**I deleted a Claude project by accident this morning. Where's the trash folder so I can get it back?**

A deleted project can't be brought back. Deleting a classic project in Claude is permanent: you can't restore the project, and you can't restore its chats, its files, or its project instructions (the directions you saved for how Claude should behave and respond in that project's chats).

For any project you might want later, use archiving. An archived project keeps its members, permission levels, and project knowledge, its conversations stay accessible, and everything is restored exactly as it was when you unarchive it.